While reviewing a colleague's setup, a security analyst asks what stops a confined Linux program from simply undoing the rule that keeps a folder unwritable. In Anthropic Sandbox Runtime (srt), every write deny on Linux is a read-only bind mount, and a bind protects a path only within the mount namespace where it was made.

That leaves an opening. Creating a user namespace requires no capability, yet it hands its creator a full capability set over a private copy of the mount tree, and the binds can be removed from that copy. For this reason srt does not let a sandboxed command create a user namespace by default. The option `allowNestedUserNamespaces` (default false) lifts the ban, and write denies must then be treated as not holding against commands run under it.